**Label GUIDs for the local Microsoft 365 connector**

A label GUID is how the local Microsoft 365 connector in Claude Desktop identifies a Microsoft Purview sensitivity label to block. The label's name doesn't work in the list. To find the GUIDs, connect to Security & Compliance PowerShell and run:

```powershell
Get-Label | Format-Table DisplayName, Name, Guid
```

A parent label's GUID doesn't cover its sublabels, so add the GUID of every sublabel that you want blocked.